**Q: I suspect my harness slices off the wrong number of messages after summarizing, or drifts the tool list. Can tooling catch that?**

`prefix_diff.py`, the script that compares captured Claude API requests for preserved-thinking problems, can catch both, provided the capture contains the on-demand compaction request itself (beta `compact-2026-09-04`). With that request available, it runs three checks:

- The compaction request's `system` and `tools` are checked against the conversation's.
- The `system` and `tools` of the adopting request, the first one that sends the `compaction` block, are compared against the compaction request.
- The range you dropped from the front of the history is checked against the messages that the compaction request carried.

The last check covers your slicing worry, and the first two cover drift in the system prompt or tools.